**How exactly do I install a plugin on the remote host so its hooks work in Claude Desktop SSH sessions?**

Open a terminal on the remote machine and install the plugin there, using the same plugin marketplace that you installed it from on your computer. If that terminal can't find `claude`, install Claude Code on the machine first, since the copy that Desktop puts there isn't on your `PATH`. Once the plugin is installed, start a new session and confirm that the hook runs. This method is for plugins that don't come from your organization. Go to your administrator instead when the plugin is your organization's, when the organization relies on the hook to block actions, or when it limits hooks.